**Answering `cursor_position` calls**

*Got a computer use call with an empty input. Is that a bug? Should I send back a screenshot showing the pointer?*

It isn't a bug if the name is `cursor_position`. In the Claude API's `computer_toolset_20260801` toolset, that action takes no parameters:

```json
{
  "type": "tool_use",
  "id": "toolu_01Ekh3vqB6yTs2mNc4Rw8pLd",
  "name": "cursor_position",
  "toolset_name": "computer",
  "input": {}
}
```

The expected answer is text, not an image. Return a short result that states where the cursor is, for example `X=512, Y=384`. Give the position in screenshot pixels, meaning the pixel space of the full-display screenshots you return to Claude, with the origin at the top left. That distinction matters if you scale screenshots down from the real display size.